**Q: The Claude Tag gateway sample checks that the token's audience is my gateway, so agents from other organizations are already shut out. That makes the channel mapping safe to turn on, doesn't it?**

No. The audience check is not a barrier between organizations, because tokens minted for another organization can carry your gateway's audience. In anthropics/claude-tag-wif-gateway-sample, the cross-organization barrier is the subject check: a pin on your own organization in the token's `sub` claim, either an exact pin or an `organization_principals` entry.

The optional channel-based agent mapping does not check the agent's organization, so it bypasses that barrier. The README lists this as a known limitation, deliberately accepted in the sample, and says to prefer subject pins.